**Q: Rendering approach for Playground concept maps? And how are clicks and drags on nodes detected?**

The playground skill's concept-map template, in the Playground plugin of Anthropic's anthropics/claude-plugins-official repository, tells Claude to use a `<canvas>` element with manual draw calls. It then lists patterns for mouse interaction. Hit testing, which means working out whether the pointer is over a node, checks the mouse position against the nodes' bounding circles on mousedown/mousemove. Dragging starts on mousedown on a node: the code tracks the offset at that point and then updates the node's position on mousemove. The mousedown and mousemove events thus serve both for finding the node under the pointer and for moving it.